**More workers running than the cap allows**

Gabriel administers developer machines and set `CLAUDE_CODE_MAX_CONCURRENT_SUBAGENTS` to a low number. Watching a colleague's Claude Code session, he counts more active workers than that and suspects the setting is broken.

The variable controls Claude Code's concurrent subagent limit, the number of subagents Claude can run at once in a session, but some runs are treated differently. Forks started with `/subtask` and resumed subagents, which continue an earlier subagent's work, count toward the limit yet aren't blocked by it, so they can still start when the cap is reached. Ultracode sessions are exempt from the limit. Workflow agents and agent team teammates don't count toward it. Gabriel should check whether his colleague's session involves any of these before concluding that the setting failed.